**Decision guide: delivering the rubric and the outcome in Managed Agents**

An outcome in Claude Managed Agents (beta) tells a session what the finished result should be and how it is scored. It is sent as a `user.define_outcome` event containing a rubric, a markdown list of criteria. Two choices come up when wiring this in.

*Should the rubric be inline or uploaded?* For a rubric used once, put the markdown directly in the event with `"rubric": {"type": "text", "content": RUBRIC}`. When many sessions share the same criteria, upload the rubric through the Files API and reference it by ID. In Python:

```python
from pathlib import Path
from anthropic import Anthropic

client = Anthropic()
rubric = client.files.upload(file=Path("/tmp/rubric.md"))
rubric_field = {"type": "file", "file_id": rubric.id}
```

Each later session can use `rubric_field` as the value of `rubric` in its event.

*One call or two?* The two-call route creates the session first with `client.beta.sessions.create` and then delivers the event with `client.beta.sessions.events.send`. The one-call route places a single `user.define_outcome` event in `initial_events` on the create request, which creates the session and begins work on the outcome together. The parameter's spelling depends on the SDK: Java and PHP call it `initialEvents`, while C# and Go call it `InitialEvents`. With either route the outcome event is enough to get the agent going, and no user message has to accompany it.

*Which platform?* Outcomes are offered in beta on the Claude API, on Claude Platform on AWS, and on Claude Models on Google Cloud (Anthropic managed). The beta header is `managed-agents-2026-04-01`.